**Replacing a library's raw error text**

A browser automation library may fail inside one of your driver's members with a message that includes a local path. Left uncaught, that exception doesn't stop a run of the beta SDK browser toolset. Claude gets an error result with the path intact, formatted `ClassName: message` in Python and `Error: message` in TypeScript. This applies to any exception besides `ToolError` and `ToolsetUsageError`. To decide what Claude reads instead, catch it in the member, write the text yourself, and raise (TypeScript: throw) a `ToolError`.